**Replies to open Claude directory cases in the compliance feed**

After a case in the Claude directory is open, a member of the organization may reply to it, and the Compliance API keeps a record of that reply. The record points to the case through `case_id` and describes it with one of four `case_type` values: `verified_request`, `upload_hosts_request`, `appeal` or `unspecified`. That is one fewer than for opening a case (`claude_directory_case_created`), which also lists `oauth_app_review`. In `GET /v1/compliance/activities`, the reply's type is `claude_directory_case_replied`.